**Saving corrections to CLAUDE.md**

CLAUDE.md, Claude Code's Markdown memory file, can store corrections that you would otherwise keep repeating. When you find yourself telling Claude the same thing again and again, for example to always use server actions instead of API routes, explicitly ask Claude to save that rule to memory. The next time you open the project, Claude will know the rule.